Windows users at an engineering consultancy keep running into path-length limits with files in their Cowork sessions in Claude Desktop. The desktop support technician also maintains a backup script that finds session folders by their `local_` prefix.

Two releases for third-party (3P) deployments addressed the long paths. Claude Desktop v1.32352.0 (2026-08-17) gave new Cowork sessions much shorter folder names on disk, making file paths less likely to exceed Windows limits. Then v1.32885.1 (2026-08-18) stored the Claude Code transcripts of new Cowork sessions under a short fixed folder name, which the bundled Claude Code 2.1.234 supported, shortening paths further.

Both changes applied to new sessions only, and existing sessions kept their folders unchanged. The technician updates the app, and affected users get the shorter paths in sessions they start afterward. The backup script needs an edit as well: tooling that matches the `local_` prefix should also match the new names.